**A result is ready one second too late**

The application has just sent Claude a running result for an OCR batch, and the batch finishes before the response returns. The output has to be held and sent in the message after that response, since two results for one async tool call need a response from Claude between them. Appending the output as its own `user` message right behind the first wouldn't help. The cause is that the Claude API merges consecutive `user` messages.